A builder brief is a reusable context document that a builder (a product person, designer or maker) gives to AI at the start of any project. Claude Academy's "AI Fluency for builders" course teaches it in the first lesson's exercise, "Build your builder brief", and compares it to onboarding an AI collaborator. Learners keep the brief after that lesson, because they reference it in exercises throughout the course.